**`WORKSPACE_ID` and `TENANT_ID` in multi-tenant MCP configuration**

`WORKSPACE_ID` and `TENANT_ID` are the example environment variables with which plugin-dev's MCP (Model Context Protocol) authentication reference shows workspace or tenant selection in Claude Code plugins. The first fills a header beside the Bearer token, and the second is placed in the server URL. Each user exports their own values.

```json
"headers": {
  "Authorization": "Bearer ${API_TOKEN}",
  "X-Workspace-ID": "${WORKSPACE_ID}"
}
```

```json
"url": "https://${TENANT_ID}.api.example.com/mcp"
```

```bash
export WORKSPACE_ID="my-workspace-123"
export TENANT_ID="my-company"
```